An office manager's developer has built an agent that restocks supplies on vendor websites. The manager insists that no order be placed until a person has agreed to it.

The `confirm` option of the beta browser toolset (`browser_toolset_20260801`) in the Anthropic TypeScript SDK does this gating. The SDK asks it before every call, and only `true` approves. Its view is limited: it sees the member (the individual tool being called), that member's input and the tab's URL. It cannot see what a click does, so it cannot tell a "Buy" button from a harmless link by effect.

The developer should therefore gate by member and by site. A person should be asked about `javascript_exec` and `file_upload` on every site. On sites where purchases, messages or accepting terms can happen, such as these vendor shops, a person should also be asked about clicks, `type`, `key` and `form_input`.